An endpoint administrator at a utility has checked every profile, had users quit the app, and backed up their data. Now the standard Claude Desktop on third-party (3P) package must come off a Windows device so the same-version offline package can go on.

After confirming again that `Get-Process -Name claude -ErrorAction SilentlyContinue` lists nothing, she has two routes. From the system account, she can run `Uninstall-Claude.ps1`, one of Anthropic's Intune scripts. Otherwise, she runs these two commands, filling in the `PackageFullName` that `Get-AppxPackage` listed:

```powershell
Get-AppxProvisionedPackage -Online | Where-Object DisplayName -eq 'Claude' | Remove-AppxProvisionedPackage -Online
Remove-AppxPackage -Package <PackageFullName> -AllUsers
```

From this point until the offline package is provisioned, no user has Claude Desktop, and nobody may sign in to Windows, sign out, or restart the device.